Several departments at a consultant's client have started experimenting with AI agents, and nobody owns the overall change. The client asks her which executive should be accountable for it.

She can point to the choice made by Canto, a digital asset management software company whose agents run on Claude. In Anthropic's customer story, CEO Wain Kellum explains that once engineering had evolved, Canto pushed every function to reimagine its work the same way. "This is primarily a people transformation," he said, and so Canto tasked its Chief People Officer with the role of Chief Transformation Officer.

In that role she is accountable for working with the functional leaders to move to an agentic operating model, one in which AI agents carry out part of the company's work. Her remit is to align people, process and technology.